Company History, in the report template of the initiating-coverage skill (equity-research plugin, Anthropic's anthropics/financial-services repository), has four parts. It opens with a founding story covering who, when, why and the initial vision. A year-by-year timeline of key milestones follows, with entries such as funding, product launches, partnerships and geographic expansion. Any major turning point or pivot comes next, if applicable. The last part describes the company's current position, recent developments and current strategy.